Marisol runs a small catering business and noticed that Claude read a supplier's web page immediately on Monday, then on Tuesday stopped to request her permission for a different page. Her business partner has never seen such a request.

Both experiences are normal for web fetch in Cowork. In a Cowork task that runs on your computer, Claude can fetch a web page in order to read it. Some links it fetches without asking, such as those you type or paste in **Manual** mode. Before fetching any other link, it asks you.

That description fits the latest version of Claude Desktop. Earlier versions can differ, and so can tasks that run in the cloud. Not every account has the prompt. Where an organization deploys Claude Desktop with its own model provider, admin settings decide which pages Claude can fetch instead.